During review of Java code that sends beta Message Batches to Claude (groups of Messages API requests handled asynchronously), the import block deserves a look. A line such as `import com.anthropic.models.messages.batches.BatchCreateParams;` belongs with the non-beta path `client.messages().batches()`. Because the class name is identical in both packages, the mismatch is invisible in the method body. If the file calls `client.beta().messages().batches()`, both `BatchCreateParams` and `BatchResultsParams` should come from `com.anthropic.models.beta.messages.batches`.